# Questions from the identity team about Claude Desktop managed MCP servers

An identity team that supports OAuth sign-in to administrator-configured MCP servers in Claude Desktop usually asks the following.

**Which redirect URI do we register?**
The default for every managed server is:

```text
http://127.0.0.1:53280/callback
```

Add it to the OAuth client you create. If clients register themselves, allow it on the authorization server instead.

**Our provider accepts any loopback port. Is the port number required?**
No. With such a provider, `http://127.0.0.1/callback` matches as well.

**Does this URI also serve gateway single sign-on or bootstrap sign-in?**
Those two flows each register their own loopback redirect URI.

**Can the port ever differ from `53280`?**
Yes, for self-registered clients. In Claude Desktop 20.24353.0 or later, the app registers its client with another port when `53280` is occupied or reserved by Windows. An authorization server that lets clients register themselves should therefore allow every port of `127.0.0.1`.

**We already have a client whose redirect URI uses `localhost` or a different port. Can we keep it?**
Yes. In the MDM or bootstrap configuration, the administrator sets `oauth.clientId` on the server's `managedMcpServers` entry, then `oauth.callbackHost` for `localhost` or `oauth.callbackPort` for the port.

**Why do requests include `offline_access` when nobody configured it?**
Claude Desktop appends that scope in order to be issued a refresh token. It does so when the authorization request has a scope and your authorization server's metadata lists `offline_access`. The administrator adjusts the scopes through `oauth.scope` and `oauth.appendOfflineAccess`, and a change to `oauth.scope` makes users sign in again.